# Briefing: Adapting the Claude in Office Bootstrap Example to Your Entra Tenant

Anthropic's anthropics/financial-services repository contains a minimal Python server for the Claude in Office `/bootstrap` endpoint, under `claude-for-msft-365-install/examples/python-bootstrap`. The endpoint gives each employee a set of skills and MCP servers. Using the example with a real organization involves work in four places.

**The catalog.** In `config.py`, edit `SKILLS` and `MCP_SERVERS`. Together they list everything that the server is able to hand out to employees.

**The access table.** `RULES`, the table that assigns catalog entries to callers, arrives with placeholder names for groups and users. Real Entra Object IDs (GUIDs) should take their place. The table is held in memory, and the example's README recommends replacing it with the organization's real source of truth, naming a database and a config service as examples.

**The app registration.** The server reads group membership from the `groups` claim in the caller's Entra ID token, and that claim is absent by default. It is turned on for the app under *App registration → Token configuration → Add groups claim*.

**The launch.** Install the requirements, look up the tenant ID by passing your own company email address to `get_tenant_id.py`, export the resulting GUID as `TENANT_ID`, and start the server:

```bash
pip install -r requirements.txt
# Find your tenant ID:
python get_tenant_id.py you@yourcompany.com
export TENANT_ID=<your-tenant-guid>
python app.py
```

These commands leave `DEV_JWKS_PATH` unset. That variable makes the server trust a self-issued signing key rather than Microsoft's, and the README warns never to set it in a deployed environment.